Updating code that requests schema-conformant Claude responses involved a dropped header and a moved parameter after January 29, 2026. On the Claude API, structured outputs exited beta that day and needed no beta header, although existing beta users could go on using it through the transition period. Amazon Bedrock and Microsoft Foundry were exceptions and kept the beta status. The setting that such code had passed as `output_format` moved to this path:

```
output_config.format
```